Priya leads a small mobile development team and has been using Claude Code for several weeks. She wants to look back over her coding sessions and browse how she has been using the tool, ideally in something she can open and click through.

The Session Report plugin answers this need. It is listed in the Claude plugin marketplace on claude.com, at claude.com/marketplace/plugins/session-report, and it generates a report of Claude Code session usage. The output is an HTML report described as explorable, so Priya can move through its contents and look into the parts that interest her. To get it, she goes to the Session Report listing in the marketplace, which offers an install option and a link to view the plugin's source. Once installed, Session Report is the plugin that produces the HTML report about her Claude Code sessions.